**`/schedule` with a Console API key or an Anthropic profile**

`/schedule`, the Claude Code command for cloud scheduled tasks (research preview), doesn't run when the session is authenticated with a Console API key or an Anthropic profile, because it needs a claude.ai subscription login. In that situation, and with feature-flag fetching enabled, submitting the command displays this message:

```
/schedule is available with Claude for Enterprise — ask your admin about migrating from API-key access
```